The Common Room signals guide, a reference file in the Common Room plugin's account-research skill, defines four relationship signals. A recently logged meeting shows an active relationship with context available. No meeting in 90+ days means the relationship is cooling and a check-in is due. An open opportunity in the CRM is an active deal, to be coordinated with the AE (account executive). A job change by a champion is either a relationship risk or an opportunity.